**Asking a question about a stored PDF in Ruby**

Pairing an instruction with an already uploaded PDF takes two blocks in one user message: one carries the request in words, the other identifies the file. With the Anthropic Ruby SDK 1.64.0 or later, where `file` came back from `client.files.upload` on the out-of-beta Claude Files API:

```ruby
content = [
  { type: "document", source: { type: "file", file_id: file.id } },
  { type: "text", text: "List the main findings in this report." }
]

message = client.messages.create(
  model: :"claude-opus-5-6",
  max_tokens: 16000,
  messages: [{ role: "user", content: content }]
)
```

The block that identifies the PDF is the `document` content block.